Deduplicating events gathered from several streams of a Claude Managed Agents (beta) session needs care with your own responses to subagent tool calls. One `user.tool_confirmation` or `user.custom_tool_result` can be present on the primary thread under one `id` and on the subagent's thread under another, which makes it look like two responses. Leave `id` out of the comparison. Match on `type` together with `tool_use_id`, or with `custom_tool_use_id` for a custom tool result.